Neither `event_start` nor `event_delta` looks like a persisted Claude Managed Agents (beta) event. These two types carry live previews of events still being generated. Persisted events have an `id` and a `processed_at` of their own, and the preview types have neither; they refer only to the `id` of the event being previewed. Persisted types are also named `{domain}.{action}`, as in `agent.message`, a convention that the two preview type strings do not follow.